An insurance help desk shows agents the policy wording behind each answer. The developer asked Claude in the prompt to add bracketed references, then wrote regular expressions to parse them and a string search to confirm that each quote really appears in the policy. That checking code has become the most fragile part of the product.

Citations on the Claude API is more reliable than this prompt-based method. The API parses citations into defined response formats and extracts the quoted passage, returned as `cited_text`, directly from the document. As a result, citations are guaranteed to contain valid pointers to the documents provided. The developer sends each policy as a `document` block with `citations.enabled=true` and reads the list of citations attached to the response's text blocks, in place of parsing brackets out of prose.